**`CLAUDE_CODE_DISABLE_SUBSTITUTION_RM_PROMPT`**

Setting `CLAUDE_CODE_DISABLE_SUBSTITUTION_RM_PROMPT=1` in the environment that launches Claude Code turns off one part of the critical-path check, which protects directories such as your home directory from `rm` and `rmdir`. The part it disables covers a recursive `rm` whose target is only the output of a command substitution:

```bash
rm -rf "$(pwd)"
```

Without the variable, Claude Code treats that command as a critical-path removal, since it can't check the target before the command runs.